Output quality on conversational, action-oriented work decided which model would serve Smartsheet's customers. The company picks a model separately for every use case, and after trying several providers for its customer-facing surfaces it judged Claude the strongest on that measure. Two things run on the chosen model, according to the Smartsheet case study: new AI features inside the product and the Smartsheet MCP Connector for Claude conversations. The model powering both is Claude Sonnet.